**One approval path for two Managed Agents policies**

Code that already handles approvals for `always_ask` tools in Claude Managed Agents also covers a second case. When the server evaluates a tool call and comes to no determination, the session pauses in exactly the same way and waits for the client. The reply identifies the call by its event ID, which starts with `sevt_`:

```json
{ "type": "user.tool_confirmation", "tool_use_id": "sevt_abc123", "result": "allow" }
```

This second case is the "pauses" outcome of the `auto` permission policy.